**Decision guide: assets that /ip-legal:portfolio cannot confidently schedule**

While initialising its register, `portfolio.yaml`, the `/ip-legal:portfolio` skill from Anthropic's claude-for-legal repository (IP Counsel plugin, `ip-legal`) may meet an asset whose deadlines it cannot compute with confidence. It gives Claude a different response depending on the cause.

**Are the jurisdiction's rules unknown?** Claude adds a stub under `custom_rules`, flags the asset `agent_managed: true`, and leaves a TODO to confirm with the foreign associate. The `custom_rules` block is one of the file's three top-level blocks, alongside `assets` and `metadata` (which holds the company, the generated, last-updated and last-audit dates, and a `source_system` of Anaqua, CPA Global, manual or none). It exists for jurisdictions that aren't built in, and the template starts it empty:

```yaml
custom_rules:   # non-built-in jurisdictions captured manually
  []
```

More generally, `agent_managed` is true for any asset managed by a foreign associate or outside counsel.

**Is a required date missing?** A patent with no grant date or a trademark with no registration date cannot be scheduled. Claude leaves the asset's `next_deadlines` list empty, adds a note in `notes`, and lists the asset as `unknown` in the initialisation summary.

**Is neither problem present?** Claude computes deadlines under the skill's built-in rules. For a trademark, the `use_in_commerce` field, which applies to trademarks only, drives the analysis of the US §8 Declaration of Use. The separate `classes` field takes Nice classes for a trademark, CPC/IPC classes for a patent, and null for anything else.